A platform engineer tried a quick local setup linking a private server to Claude, and it worked. His manager now asks whether the same tool can put it on the company's Kubernetes cluster.

It is not built for that. Anthropic's mcp-tunnels plugin targets only the manual-credentials, single-host, local-testing path: one machine, Docker Compose, and credentials supplied by hand.

Its README sends three other cases to the official deployment guides. One is a hardened single-host deployment, described as non-root, with a read-only rootfs and dropped capabilities. Another is a Kubernetes deployment. The third is programmatic access via Workload Identity Federation. The two guides it names are "Deploy with Docker Compose" and "Deploy with Helm". For the cluster, the engineer leaves the plugin's `/create-docker-mcp-tunnel` command and turns to those guides.